**Q: Hey, quick one. How many output tokens per minute am I allowed in Claude fast mode, and can I look it up without writing code?**

Yes. Open the Rate limits page in the Claude Console at platform.claude.com/spending/rate-limits, which shows your fast mode rate limits. They are separate from your standard limits.

If you later want the numbers at runtime, the API response carries three output-token headers:

| Header | What it tells you |
| --- | --- |
| `anthropic-fast-output-tokens-limit` | The most fast mode output tokens allowed per minute |
| `anthropic-fast-output-tokens-remaining` | How many fast mode output tokens are left |
| `anthropic-fast-output-tokens-reset` | When the fast mode output token limit resets |

One exception applies: on Claude Models on Google Cloud (Google managed), rate limits and quotas are managed by Google Cloud.